# Revising Claude Enterprise spend governance over time

In Claude Enterprise, consumption is measured in tokens and drawn from a pool shared by the whole organization, so one group's heavy month draws on everyone's pool. The controls that govern this spend are meant to be revised. The default model, the effort caps (limits on the effort level a role can use) and the cadence of spend reviews can each be adjusted as data comes in. Every such change takes effect from the point it is made.

The review cadence is a clear case. A monthly baseline should tighten to a weekly or biweekly rhythm for as long as the spend picture is still taking shape. Typical triggers include the opening months of a rollout, the arrival of a new group or a new surface such as Cowork or Claude Code, and a budget that has no headroom. When reviews start producing fewer changes and the need for them plateaus, the interval can lengthen again.

One kind of group gets an additional review. Where a regulated group's spend needs separate oversight, that group should have a dedicated review with dedicated owners. The dedicated review supplements the organization-wide one, whatever frequency the organization has chosen.

The administrator agrees the overall approach with the budget owner. That conversation covers three items: the proposed defaults, the review cadence together with who will run it, and the rule that applies before any cap increase is approved. Such a rule checks that extra spend is justified and not a symptom. It should also question repeat requests from the same group, which can mean either that usage is growing or that the cap was set below what members need.